**Workload Identity Federation for a `vertex` upstream**

Workload Identity Federation is a credential option for a Claude apps gateway that runs outside GKE, Cloud Run and GCE and sends requests to Google Cloud's Agent Platform through a `vertex` upstream. The steps are:

1. Set up Workload Identity Federation.
2. Create a credential configuration file with `gcloud iam workload-identity-pools create-cred-config`.
3. Put the file on the gateway and set `GOOGLE_APPLICATION_CREDENTIALS` to its path.
4. Use `auth: {}` on the upstream in `gateway.yaml`.

If you chose a token file as the credential source, refresh that file before its token expires.